**Q: I'm new to the Zoom Video SDK for Web and have no strong feelings about resolution. I gathered that 360p is the one to start with. Did I get that right?**

You did. The video-rendering guide in the Zoom plugin, a partner-built Claude plugin in Anthropic's knowledge-work-plugins repository, labels `VideoQuality.Video_360P` as the standard level and the recommended default for `attachVideo()`. Its numeric value in the `VideoQuality` enum is 2, the middle of the five levels.

```javascript
const element = await stream.attachVideo(userId, VideoQuality.Video_360P);
```

The guide's basic examples follow that recommendation. They pass `Video_360P` when attaching your own camera, when a remote user starts video, and when rendering participants who were already on camera before you joined the session.